**Personal connectors in Claude Tag launched on Enterprise first, right?**

The order was the reverse. As of Anthropic's announcement on September 24, 2026, personal connectors in Claude Tag were rolling out on Team plans, with Enterprise plans to follow. Claude Tag is the beta product that adds Claude to a Slack channel, and personal connectors let Claude use the tools connected to a member's own Claude account for requests that member makes there. Anthropic also said that Enterprise admins will be able to require review for everyone before responses post.